**Four questions developers ask first about Claude task budgets**

Task budgets are a beta feature of the Claude API, enabled with the `task-budgets-2026-03-13` beta header. The answers below apply to supported models such as `claude-opus-5-6` and `claude-sonnet-5-6`.

*What am I actually giving the model?*
You give it a number of tokens for a full agentic loop, meaning all the work Claude does in response to one user request, often through many tool calls. Thinking, tool calls, tool results and output all draw on that number. The budget is advisory: Claude uses it to prioritize work and to finish gracefully as the tokens are consumed.

*How does Claude know what is left?*
The server injects a budget-countdown marker throughout the conversation. It shows the tokens remaining in the current loop, and it updates while Claude generates thinking, tool calls and output and while it processes tool results.

*Can my application read that countdown?*
No. Only the model sees it. Responses carry no remaining-budget field, the `usage` object holds no `task_budget` information, and the SDK offers no accessor. To follow spend yourself, add up token usage across the requests in your loop. When carrying a budget across compaction, you can pass your own figure forward in the `remaining` field of `task_budget`.

*I already set effort. Is a budget redundant?*
The two settings are complementary. The effort parameter governs how thoroughly Claude reasons about each step, while the task budget caps the total work across the loop. Both belong in `output_config`, and one request can carry both:

```json
{
  "output_config": {
    "effort": "high",
    "task_budget": { "type": "tokens", "total": 100000 }
  }
}
```